**Q: Am I right that only two Confluence content formats work for both reading a page and writing it back?**

You are. The `confluence-api` skill reference in Anthropic's `claude-tag-plugins` repository marks two Confluence Cloud body formats as both readable and writable. One is `storage`, a string of XHTML containing `<ac:...>` macros. The other is `atlas_doc_format`, a JSON string containing an ADF document. A third format, `wiki`, can be written but not read; it is legacy wiki markup and is deprecated.

The format is chosen differently in each direction. On GET requests you ask for it with `?body-format=X`, and on writes you set `body.representation`. For example:

```
GET /api/v2/pages/{id}?body-format=storage
```